Grace runs an automated review step from a build script. After an update, the step refuses to run, although the same command on her own terminal simply asks her a question first.

Claude Code 2.1.309 changed `claude ultrareview` to require workspace trust. On a terminal it asks. Otherwise it refuses, which is what happened in Grace's script. Scripts have two ways through.

The first is to pass `--trust-workspace`. The flag takes no value, so a PR number or base branch goes before it. For PR number 123:

```bash
claude ultrareview 123 --trust-workspace
```

The second is to set this environment variable:

```bash
CLAUDE_CODE_DISABLE_ULTRAREVIEW_TRUST_CHECK=1
```

Grace chooses the flag and places the PR number ahead of it in her script.